**When `between_tools` saves time on Sonnet 5.5**

Sonnet 5.5's `thinking: {"type": "between_tools"}` setting on the Claude API, available at `high` effort or below, skips the reasoning before a reply's first output. It therefore saves time only when that reply would otherwise have opened with a long think, as a long written reply does. An agent whose replies always begin with a lookup has no up-front thinking to remove, so the setting gains it nothing.